**Which accounting system does the knowledge-work-plugins finance plugin come connected to?**

None. The finance plugin in Anthropic's knowledge-work-plugins GitHub repository has a connector category called ERP / Accounting, and its files refer to that category with the placeholder `~~erp`, which stands for whatever tool the user connects there. No server is included for it. The plugin's connector table shows a dash in the included servers column, with the explanation "no supported MCP servers yet". Four products are named as other options for the category: NetSuite, SAP, QuickBooks and Xero. They are listed as options only, so none of the four comes as an included server with the plugin.